**`no-surface` in a Claude Code mod's `$.ui.open` result**

A `reason` starting with `no-surface`, alongside `isPlaced` set to `false`, tells a Claude Code mod that its `$.ui.open` call placed no pane because nothing is attached to draw on. A `claude -p` run and an Agent SDK run are examples. If the call comes from the mod's `command.run` hook, have that hook return `{ text }` in place of opening a pane.